**Q: We reuse one `context_management` config everywhere. Requests with thinking disabled on Claude Sonnet 5 now fail with a 400. Also, does compaction think?**

Check whether the shared config includes thinking block clearing. The Claude API returns a 400 error for that feature whenever thinking is off, so leave it out of those requests or turn thinking on for them.

As for compaction, it follows the request. Whether you use the `compaction` field (compaction on demand) or a `compact_20260112` edit (compaction at a token threshold), the call that writes the summary uses the `thinking` setting of the request it belongs to, and it works within that request's `max_tokens`.